Teams that want to keep their Anthropic organization and their Claude Managed Agents resources in Terraform configuration files, managed as code, have a provider for that purpose. It is the Anthropic Terraform provider, currently a public beta, developed in the anthropics/terraform-provider-anthropic repository on GitHub. Maintenance is handled by Anthropic itself, and the repository's CONTRIBUTING.md file covers contributions.